# Four Tags in the Zoom Phone API Reference

Anthropic's knowledge-work-plugins GitHub repository contains a Zoom plugin under `partner-built/zoom-plugin`. One of its files, `skills/rest-api/references/phone.md`, is an inventory of Zoom Phone API endpoints. Every path in it sits under the base URL `https://api.zoom.us/v2`, and operations are grouped by tag, a label for one functional area. Four of these tags differ widely in size.

| Tag | Operations |
|---|---|
| IVR | 2 |
| Line Keys | 3 |
| Monitoring Groups | 9 |
| Outbound Calling | 24 |

IVR is the smallest of the four. Both of its operations use one path, `/phone/auto_receptionists/{autoReceptionistId}/ivr`, so an IVR is always reached through its auto receptionist. A GET request reads it (`getAutoReceptionistIVR`), and a PATCH request changes it (`updateAutoReceptionistIVR`).

Line Keys are reached through an extension instead. On `/phone/extension/{extensionId}/line_keys`, GET returns line key position and settings information (`listLineKeySetting`), and PATCH updates that information in a batch (`BatchUpdateLineKeySetting`). The third operation adds a line key ID to the path: DELETE `/phone/extension/{extensionId}/line_keys/{lineKeyId}` deletes a line key setting (`DeleteLineKey`).

Outbound Calling is large because it repeats itself. The same six operations appear at each of four levels, which gives 24 in total. Each level has its own path prefix:

```
account       /phone/outbound_calling/...
site          /phone/sites/{siteId}/outbound_calling/...
user          /phone/users/{userId}/outbound_calling/...
common area   /phone/common_areas/{commonAreaId}/outbound_calling/...
```

The names in parentheses above are operation IDs, the identifiers that the inventory lists beside each method and path.